# What Reaches Claude's Context: Four Changes from October 2026

A Claude Code session works inside a limited context, and compaction is the step that condenses a long conversation. Four changes in versions 2.1.296 (October 9, 2026) and 2.1.299 (October 14, 2026) affected what enters that context and when it is condensed.

**Subagent compaction.** Version 2.1.296 added `autoCompactWindow`, accepted both in a subagent's frontmatter and in `--agents` definitions. With it, a subagent can auto-compact earlier than the main conversation's window.

**Whole-file reads.** The Read tool has size limits on text files. Version 2.1.296 gave it an `allow_large` option, which let Claude read past those usual limits in a single call. Two conditions apply: Claude needs the whole file, and the context has room for it.

**MCP text.** Model Context Protocol (MCP) servers supply tool descriptions and server instructions. In 2.1.296, the default limit on descriptions sent up front and on server instructions doubled, from 2,048 to 4,096 characters. Version 2.1.299 then made an exception: descriptions and instructions from Anthropic's first-party MCP servers at `api.anthropic.com` began reaching Claude in full instead of being cut at 4,096 characters.

**Skills after compaction.** The `/reload-skills` command re-sends the full skill list to Claude, and that is the way to get skills back once a conversation has been compacted. Version 2.1.299 improved the command so that it said this itself.

Since each change depends on a version, run `claude --version` to see which of them an installation includes.